**Custom headers for MCP servers over SSE**

Specifying custom headers in the config of an MCP (Model Context Protocol) server that used SSE (server-sent events) became possible in Claude Code on May 9, 2025, with version 0.2.106. The transport itself was already there by then. Claude Code had added support for the MCP SSE transport on April 2, 2025, in version 0.2.54.